Claude Managed Agents is organized around four core concepts. The Agent, at `/v1/agents`, is the stored configuration of model, system prompt, tools, MCP servers and skills. The Session, at `/v1/sessions`, is a stateful interaction with that agent. The Environment, at `/v1/environments`, is the template for provisioning containers. The fourth concept, the Container, is the isolated compute instance in which tools execute, and it is the only one of the four that has no API endpoint of its own.